The lead's own `description` matters when a Claude Managed Agents (beta) lead rosters `{"type": "self"}`, the entry that lets it spawn a copy of itself. The lead picks whom to spawn from each entry's name and description, so this text can state what a copy is for. A specialist's `description` instead covers what the agent does, what to give it and what it reports. An engineering lead in the Python SDK might use:

```python
description="Plans and makes code changes and integrates specialist reports. A copy can be spawned to own one independent change.",
```